**Q: We install Claude Code on our SSH hosts ourselves. Some remote Code sessions stopped starting after Claude Desktop updated to 20.3155.1. What did we miss?**

Check the Claude Code version on those hosts first. Claude Desktop v20.3155.1 (2026-12-24) changed the version that SSH hosts need to Claude Code 2.1.358. Administrators who install Claude Code on SSH hosts themselves, or who serve it from their own mirror, had to add 2.1.358 before users' computers updated. Until they did, sessions on those hosts might not start.

The SSH helper was not the part that moved: it stayed the same as in Claude Desktop 19.39161.1. Add Claude Code 2.1.358 to the hosts or the mirror. The requirement rose again later, to 2.1.359, with Claude Desktop v20.24353.0 on 2027-01-05.